**Saving an eval with its skill**

A finished eval, the reusable check on whether a skill's output is good, can be stored inside the skill it tests. The Claude Academy course AI Fluency for Scientists (beta) does this by asking Claude:

```
Add the final eval to the end of my [name of your skill] skill, under the heading “How to check the result.” Then show me the instructions.
```

The request places the eval at the end of the skill and has Claude display the instructions.